**Pre-approving some tool calls and blocking others**

A developer building an agent on the Claude Agent SDK often knows ahead of time which tool calls are fine and which should never run. Allow rules cover the first group, and deny rules cover the second. The option names depend on the SDK language. Python code passes allow rules through `allowed_tools` and deny rules through `disallowed_tools`, for example `allowed_tools=["Read", "Grep"]` and `disallowed_tools=["Bash"]`. TypeScript code uses the camelCase names, `allowedTools` for approvals and `disallowedTools` for blocks.